**Q: Porting Claude Tag code from the Java SDK to PHP. Both use camelCase, so the names carry over unchanged, right?**

Only some do. For the Claude Tag API (beta, Claude Enterprise organizations only), the Slack ID filters end in `Id` in Java but `ID` in PHP:

| API name | Java | PHP | C# and Go |
| --- | --- | --- | --- |
| `slack_workspace_id` | `slackWorkspaceId` | `slackWorkspaceID` | `SlackWorkspaceID` |
| `slack_channel_id` | `slackChannelId` | `slackChannelID` | `SlackChannelID` |
| `include_inherited` | `includeInherited` | `includeInherited` | `IncludeInherited` |
| `updated_at` | `updatedAt` | `updatedAt` | `UpdatedAt` |

So `includeInherited` and `updatedAt` move over as written, while the two lookup filters need their final letter capitalized. C# and Go share one set of names, each starting with a capital.